The `/apollo:prospect` skill in the Apollo plugin for Claude Code and Cowork ends by offering five next actions after the lead table:

1. Save all leads to Apollo through `mcp__claude_ai_Apollo_MCP__apollo_contacts_create` with `run_dedupe: true` for each lead.
2. Load them into a sequence: ask which one, then run the sequence-load flow.
3. Deep-dive a listed company with `/apollo:company-intel`.
4. Refine the search by adjusting filters and re-running.
5. Export the leads as a CSV-style table for copy-paste.